Browsing autocomplete in her editor, Hana found three timing fields on the TypeScript Agent SDK's final result message and added them to her latency dashboard. A week later, all three columns are still empty, and she wonders whether her install is broken.

Nothing is broken. On `SDKResultMessage`, the fields `first_stream_post_ms`, `first_stream_post_ack_ms` and `first_stream_post_wall_ms` are timings for uploading the turn's first stream event, and they require Agent SDK v0.3.260 or later. Claude Code records them only in sessions it streams to claude.ai, such as cloud sessions. The results that `query()` yields don't carry them, and `query()` is where Hana's data comes from.

She can drop the three columns. For response timing, the success arm offers other optional fields, including `ttft_stream_ms`, the milliseconds until the response stream opens, and `ttft_ms`, measured when the first complete assistant message arrives.